Seven days of review on GitHub without an objection are enough for a recommendation to count as approved. This method is called lazy consensus, and it is how participants in the MCP Enterprise Interest Group settle the recommendations they send to Model Context Protocol Working Groups. After approval, packaging and delivery to the relevant Working Group or Interest Group fall to the facilitators.